**My team commissioned a custom study with Morning Consult. I'm assuming the Morning Consult plugin for Claude only covers their syndicated data, so our own study wouldn't be reachable. Is that right?**

No, the plugin covers both. The Morning Consult plugin for Claude lets users ask questions across Morning Consult's syndicated data, which spans four kinds: brand, audience, industry, and economic data. It also lets them ask those questions alongside custom research that they have conducted with Morning Consult. The Claude Marketplace listing words it as asking across the syndicated data "alongside your custom research conducted with Morning Consult." A commissioned study like yours fits that description, since the custom research named there is research done with Morning Consult.